A gateway written in TypeScript may forward requests to the Claude API through its own HTTP layer, with no Anthropic SDK involved. Its OpenTelemetry traces can still connect to API spans, the spans for the API side of each request. Before the request leaves, the gateway copies the trace context of the currently active span into the request headers. A `W3CTraceContextPropagator` does this through its `inject` method, and the line depends on `@opentelemetry/core` and `@opentelemetry/api`:

```typescript
new W3CTraceContextPropagator().inject(context.active(), headers, defaultTextMapSetter);
```

Here `headers` is the set of headers that goes out with the request.